Noor leads a small agency team, and a new hire's copy of their video consultation app stops at startup because a module cannot be found. They have already traced it to the Zoom dependency, which points to a relative local link (`../`) that does not resolve in the copied project. Noor needs the steps to repair it.

This is the Metro error that cannot resolve `@zoom/react-native-videosdk`. The Zoom plugin's React Native Video SDK troubleshooting guide, in the GitHub repository anthropics/knowledge-work-plugins, says to pin and install a published package version in place of the link. Its example is:

```
@zoom/react-native-videosdk@2.4.5
```

Version 2.4.5 is given as an example. Two steps follow the install: reinstall node modules, then restart Metro. With a published version pinned, the dependency no longer relies on the relative link.